Some features of Client View, the full-page interface of the Zoom Meeting SDK for Web, may not be available when a meeting is embedded in a custom container instead. Core meeting functionality is supported in that embedded mode, which is called Component View. The route for requesting more, as the Component View skill in the Zoom plugin advises, is Zoom Developer Support.